**Division of labor between a chat framework and a managed session**

A chat application built on Claude Managed Agents (beta) has two halves. Anthropic's app quickstarts for Vercel's Chat SDK, assistant-ui and CopilotKit AG-UI all split the work the same way. Each is a complete application that can be run, each joins Managed Agents to one popular chat framework, and all three sit under `managed-agents/` in the `anthropics/claude-quickstarts` GitHub repository.

| Responsibility | Owner |
| --- | --- |
| Drawing the chat surface | Chat framework |
| Running the agent loop | Managed session, server-side |
| Holding the transcript | Managed session |
| Running tools in a sandbox | Managed session |
| Streaming events | Managed session |
| Rendering those events | Front end |

A session is a running agent instance inside an environment. The agent loop is where Claude, running on a supported model such as `claude-opus-5-6`, determines from the user's message which tools to use, and the platform runs that loop so the application does not have to. Bash commands, file writes and other tool calls happen inside the sandbox, with two exceptions: web search and web fetch run outside it.

The personal finance assistant in `managed-agents/copilot-kit-ag-ui` makes the split concrete. CopilotKit supplies the chat. The AG-UI adapter for Claude Managed Agents connects the halves by pairing every chat thread with a managed session and delivering replies token by token. Custom tools then display interactive charts inline, among the messages of the conversation.

Sessions are stateful resources, and their transcripts persist until you delete them.